The Spend Limits API for Claude Enterprise organizations has eight endpoints split across two resources: spend limits and spend limit increase requests. The spend limits resource accounts for four of them:

```
GET /v1/organizations/spend_limits/effective
GET /v1/organizations/spend_limits/{spend_limit_id}
POST /v1/organizations/spend_limits
DELETE /v1/organizations/spend_limits/{spend_limit_id}
```

Together they read each member's effective spend limit (the one that actually applies) and period-to-date spend, and they set or clear a per-user override.